Putting away a subagent that is still mid-task takes two steps in Claude Managed Agents (beta): stop it, then archive it. Archiving demands an idle thread, and the event that stops a running one is `user.interrupt`. In the Python SDK:

```python
client.beta.sessions.events.send(
    session.id,
    events=[{"type": "user.interrupt", "session_thread_id": thread_id}],
)
```

Here `thread_id` identifies the subagent's thread in the multiagent session. This sequence does not work for a thread of a dynamic workflow run, because such a thread cannot be archived at all until its run is no longer open.